**Claude works across the whole discovery record**

Claude, when given the discovery documents for a case, can identify patterns across the entire record instead of only summarizing individual files. Providing the documents is the context step of a discovery analysis. With contracts, emails, invoices and status reports available together, Claude can connect them, for instance by relating scope changes discussed in email to the change orders and invoices from the same project.